**Which field tells me an admin overrode a failed plugin scan? I've been through the whole version response and can't spot it.**

No such field exists. The Plugins API for Claude Enterprise organizations gives no sign that someone allowed a failed content scan in claude.ai. An allowed failure can appear in `content_scan` as `completed` with `warn`, and an ordinary warning appears that way too. Every `warn` therefore has two possible origins: the scan raised a warning, or the scan failed and an organization owner (or a member whose custom role can manage **Libraries**) allowed the version.

Watching for changes won't catch every approval either. If a version's scan already reads `warn`, allowing it leaves its `content_scan` exactly as it was.